**Does `type` in the Claude API's profile-delete response ever vary? I'm wondering whether I need a switch statement.**

It doesn't vary. The `DeletedUserProfile` object that comes back from `DELETE /v1/user_profiles/{user_profile_id}` has a `type` field for its object type, and the value is always the string `"user_profile_deleted"`. There are no alternative values to branch on within that object, so you can model the field as a constant. To learn which profile the response is about, look at the `user_profile_id` field of the same object, which carries the `uprof_` ID of the deleted profile.